**Picking the right setting to rein in an agent**

To bound the overall run of an agent in Claude Managed Agents (beta), set a budget, choose its tool set, and define permission policies. That trio limits the agent loop, the part that runs on Anthropic's servers. When the concern is a shell command or file operation inside the sandbox, the tool set and permission policies still apply, and the third control becomes environment networking. Those three are what limit `bash` and the file tools.